Mod authors testing against Claude Code 2.1.299 have three things to check. Assertions that compare a whole `ui.render` tree need `part: { plugin }` on the mod's Box or Text root, since `claude plugin test` now adds it to name the mod. Ten seconds is the time a mod's served `$` method has to answer before the test command fails the call, matching session behavior. Finally, code that assumed it saw only main-loop turns should look at `e.agentId`, which the main loop lacks, because subagent and teammate turns now reach the `turn.start` hook too.